A game studio's build agent calls an in-house MCP tool whose debug output includes the incoming request headers, base64-encoded. The developer assumes this is harmless, having seen tokens blanked out of error messages before.

That assumption goes too far for self-hosted Claude Managed Agents. The server does replace an agent identity token, the short-lived JWT that names the agent, with `[agent token removed]` when an MCP server repeats it. The replacement handles only a simple echo, such as the token appearing in an MCP tool's error message.

An MCP server can still put the token in a tool result cut into pieces or encoded differently. The model reads that result. So can anyone able to read the session's events, including the worker that runs the agent's shell and file tools. A holder can act as the agent at the token's audience until expiry, so the studio should drop the headers from that output.